Amazon Bedrock offers Claude through interfaces that take beta opt-ins differently, so the endpoint decides the method. On `bedrock-mantle` endpoints the names go in the `anthropic-beta` header, as they do on the Claude API, Claude Platform on AWS, Microsoft Foundry and Google Cloud. Names are spelled alike wherever they are accepted, but acceptance varies by platform. InvokeModel reads the body rather than a header and expects a separate element for each name in the `anthropic_beta` array:

```json
"anthropic_beta": [
  "thinking-binding-controls-2026-08-01",
  "mid-conversation-tool-changes-2026-07-01"
]
```